**Design Note: Choosing the "All connectors" Level in Claude Enterprise Custom Roles**

A custom role on the Enterprise plan has a Connectors tab with an "All connectors" row. Its value shapes present access and also decides what happens to connectors added later.

**Starting points.** Roles that already exist when connector permissions are enabled are seeded with "All connectors" at "Always allow." Members' access doesn't change at that moment, and administrators narrow it afterward. A newly created role starts more cautiously, at "Needs approval" on every connector, which the create-role flow displays before the role is saved.

**Behavior when a connector is added.**

| "All connectors" row | Treatment of a newly added connector |
|---|---|
| Always allow | Covered automatically at "Always allow" |
| Needs approval | Covered automatically at "Needs approval" |
| Blocked | Covered automatically at "Blocked" |
| Custom | "Blocked" until someone sets it |

A role seeded at enablement and never edited therefore picks up each new connector at "Always allow." A role set to "Custom" needs a deliberate choice for each one.

**Tool-level grants.** "Custom" is also available on an individual connector. Setting a connector to "Custom," giving one tool "Always allow" or "Needs approval," and leaving the rest "Blocked" grants that tool without the whole connector.

**Overlapping roles.** A block in one role doesn't hold if the member has another role that grants the connector, since the most permissive grant wins. A tightly scoped new role achieves little for someone who also holds a seeded "Always allow" role. The conflict warning on the connector row lists the competing roles. Role-level blocks also apply only to members whose role is set to "Custom."